An undergraduate's analysis of paired RNA and surface protein data crashed for lack of memory. He also worries that his small antibody panel separates the cells poorly.

Both cases appear in the troubleshooting table of the totalVI reference in the scvi-tools skill of Anthropic's Bio-Research plugin. totalVI jointly models the RNA and protein parts of CITE-seq data. The table says a memory error comes from too many genes and is fixed by reducing `n_top_genes`, the number of highly variable genes kept. In the reference's `analyze_citeseq` function, that parameter defaults to 4000, so he should pass a smaller number.

The second worry needs no fix. The table calls poor protein clustering caused by having few proteins normal, because totalVI uses RNA for structure.